The throttling code that a mobile developer wrote for his recipe app has a requests-per-minute number typed directly into it. He would prefer to read the workspace's actual figure at startup, and he needs to know where in the response it sits.

In the Claude API's List Workspace Rate Limits response (a beta endpoint), each entry in `data` has a `limits` array, and each item there describes one limiter with four fields. This sample uses placeholder zeros:

```json
{
  "org_limit": 0,
  "source": {
    "type": "workspace"
  },
  "type": "requests_per_minute",
  "value": 0
}
```

`type` names the limiter, for example `requests_per_minute` or `input_tokens_per_minute_cache_aware`. `value` is the workspace's figure, `org_limit` is the organization's figure for reference or `null`, and `source` says where `value` comes from. He looks for the item whose `type` is `requests_per_minute` and reads `value`, sending `include_inherited=true` so that the item also appears when it has no workspace-level override.